**When Claude Code gives up waiting on a usage limit**

A wait for a claude.ai usage limit can end with the task left unfinished. If you cancel it yourself with `Esc`, `Ctrl+C`, or **Don't continue automatically**, this notification isn't sent. It is sent when the continuation never reached the model because it was blocked, when the resumed task ran into the limit repeatedly, or when, in a wait that Claude Code began itself, the reset slid beyond 24 hours away or `autoContinueAtUsageLimit` was switched off. From v2.1.234, a `Notification` hook catches these cases by matching `quota_auto_resume_disabled`.